The tide-table service behind a Claude-powered sailing route planner went down during testing, and the lookup tool threw exceptions. To keep the results file complete, the developer recorded those cases with a score of zero.

In the `/claude-api build-eval` layout, such attempts belong in `errors.jsonl`, a sidecar file for anything that failed before producing output that could be graded. That covers a tool exception, an API error that outlasted its retries, a case that hit the wall-clock ceiling, a grader crash, and a response served by the wrong model.

None of these may be written to `results.jsonl`, for two reasons. Resume skips every `(case, rep)` key, meaning one case at one repetition, that already has a row, so the sailing cases would never run again. The zeros would also blame the model for a broken tide service.